**Q: I assume Zoom's division endpoints come in `:admin` and `:master` versions, like the group ones. Correct?**

No. In the granular OAuth scopes reference of the partner-built Zoom plugin (anthropics/knowledge-work-plugins), every Divisions endpoint under Zoom User lists a single scope, and it always ends in `:admin`. The seven entries are:

| Endpoint | Scope |
|---|---|
| Create a division | `division:write:division:admin` |
| Get a division | `division:read:division:admin` |
| List divisions | `division:read:list_divisions:admin` |
| Update a division | `division:update:division:admin` |
| Delete a division | `division:delete:division:admin` |
| List division members | `division:read:member:admin` |
| Assign a division | `division:write:member:admin` |

Neither a `:master` form nor an unsuffixed form appears for any of them. Assigning a division uses the `member` scope with `write`, not a `division` one.